**Does our retention setting change what the Compliance API shows after context compaction in a local session?**

It can. When a client rewrites or compacts its conversation history partway through a session, the transcript gets a marker message at that point and normally carries on with the new content the client sent.

Part of that new content is held back when two conditions are both true: your organization has a finite retention period, and the new content includes assistant messages. The transcript then withholds the new content up to and including its last assistant message, and a second marker notes the omission. You still get the user messages that come after that point, followed by the rest of the session.